**Q: A colleague told me that JetBrains found Claude's refactorings succeed 59% of the time. Is that what the number means?**

No, the 59% is an increase and not an absolute success rate. According to JetBrains' internal benchmarks, Claude delivered a 59% increase in user-driven refactoring success compared with a popular frontier LLM (large language model). User-driven refactoring means code improvements that a developer requests, and success was measured as the ratio of syntactically correct code generated. Anthropic's customer case study on JetBrains reported the result and took it to show that Claude handles developer-requested improvements more reliably. The case study does not identify the Claude version or the model it was compared against.